A field named `reason` with type `String` says little about what belongs in it. When building structured outputs (Claude responses that follow a JSON schema) with the Anthropic Ruby SDK, a developer can put explanatory text into the schema for that field. The text is passed through the `doc:` keyword, shown here inside an `Anthropic::BaseModel` subclass.

```ruby
class FamousNumber < Anthropic::BaseModel
  required :value, Float
  optional :reason, String, doc: "why is this number mathematically significant?"
end
```